Data that came from `claude.ai/design` can't be assumed to sit under a Claude Enterprise organization's own key. That address belongs to the retired standalone app, whose data might fall outside customer-managed encryption keys (CMEK). A design that appears in a conversation, or one found in the **Artifacts** tab, does get the organization's key. Location is therefore what settles CMEK coverage for Claude Design.